A landscape architect's proposal tool bundles scanned site plans, soil reports and dozens of reference pictures into a single Claude request on Amazon Bedrock. The developer checks only the token estimate before sending, and a 26 MB bundle passes that check easily.

Tokens are one of two limits. Bedrock caps request payloads at 20 MB, and a request heavy with large documents or many images might reach that size while it is still inside the model's token limit. This bundle is 6 MB over.

Switching models does not address it. On the `bedrock-runtime` endpoint, Claude 4.6 and later models have a 1M-token context window, yet the 20 MB payload cap still holds for their requests.

The tool should measure the size of the request payload alongside its token estimate, then send fewer or smaller files per request when the total approaches 20 MB.